**Worked example: taking one matter from opening to archive with `/litigation-legal:matter-workspace`**

Suppose a small-firm lawyer uses Anthropic's litigation-legal plugin with matter workspaces enabled and takes on a new engagement. A matter workspace is a folder of context for one client or engagement, named by a slug. Slugs are lowercase with hyphens, so the lawyer picks `acme-msa-2026`.

Before acting on any subcommand, the `matter-workspace` skill has Claude read `~/.claude/plugins/config/claude-for-legal/litigation-legal/CLAUDE.md` and confirm that the `## Matter workspaces` section is populated. It also tells Claude to show the lawyer what changed and to confirm before writing.

**Opening the matter.**

```
/litigation-legal:matter-workspace new acme-msa-2026
```

A short intake interview runs, `matters/acme-msa-2026/matter.md` is written, and `history.md` and `notes.md` are seeded.

**Making it active.**

```
/litigation-legal:matter-workspace switch acme-msa-2026
```

This updates the `Active matter:` line in the practice-level CLAUDE.md.

**Stepping away from all matters.**

```
/litigation-legal:matter-workspace none
```

The same line now reads `none — practice-level context only`, and the lawyer works without an active matter.

**Closing the matter.**

```
/litigation-legal:matter-workspace close acme-msa-2026
```

The folder moves to `matters/_archived/acme-msa-2026/`, and the close date is logged in `history.md`. Nothing is deleted, so the closed matter stays readable for retention and conflicts purposes. Should a slug end up reused across archived and active matters, the archived one is preserved under `_archived/<slug>/`.